**`config: {type: cloud, ...}` in an `ant apply` environment file**

`config` is the key of a Managed Agents environment definition that sets the environment type and its networking. For `ant apply` (Anthropic CLI, 2.18.0 or later) it sits next to `name` in a YAML file whose contents are the environment create body. The example below declares a `cloud` environment called `summarizer-env`, with networking of type `limited` and `allow_package_managers` set to `true`.

```yaml
# environments/cloud.yaml
name: summarizer-env
config: {type: cloud, networking: {type: limited, allow_package_managers: true}}
```